**Managed Agents sessions: ZDR status and budget platforms**

Claude Managed Agents sessions are stateful resources, with or without a budget, and their transcripts persist until you delete them. They are not eligible for ZDR, except for self-hosted Managed Agents under Legacy ZDR. Session budgets, the optional spend caps on these sessions, are offered in beta on the Claude API, Claude Platform on AWS and Claude Models on Google Cloud (Anthropic managed).